A founder running a small scheduling startup assumed that young companies like hers would be ahead of big corporations in letting AI run chained tasks. An investor disagreed, and she went looking for figures.

Anthropic's 2026 State of AI Agents Report sided with the investor. Enterprises led in agents that perform multi-step workflows, at 62%, compared with 55% for mid-market companies and 53% for startups and SMBs (small and mid-sized businesses). The gap held at the more advanced levels too. Agents working across functions or on end-to-end processes were reported by 20% of enterprises, 15% of mid-market companies and 13% of startups and SMBs. Agents operating autonomously on complex tasks with limited human oversight appeared at 15% of enterprises, 12% of mid-market firms and 8% of startups and SMBs.